**Colleague search in the Cloverleaf integration for Claude**

The Cloverleaf integration for Claude, which brings personality assessment insights into Claude conversations, includes organization search as a key feature. A user can search their organization and open any colleague's personality and coaching profile. A limit applies: the results cover only the people and insights that the user is already allowed to see in Cloverleaf.